The "paused" badge on a genealogy site's family-tree job behaves perfectly when the job reaches its spending cap. When a user presses Stop, the badge sometimes never appears.

Both behaviors are consistent with Claude Managed Agents (beta, header `managed-agents-2026-04-01`), where `workflow_run.*` events arrive on the session's stream if the agent has dynamic workflows turned on. A workflow run paused at the session's budget is reported by `workflow_run.status_idle`, and `workflow_run.status_running` comes again when it resumes. Each carries `workflow_run_id`.

Interrupts lack that guarantee. A pause after an interrupt might not send `workflow_run.status_idle`, and a resume after one might not send `workflow_run.status_running`. The site should record the `user.interrupt` that it sent and avoid blocking on either status event. That interrupt stops the agent but ends no workflow run.